Marisela runs IT for a regional logistics company whose staff use Claude on an Enterprise account. Her finance director has asked who is spending what, and how the company can avoid being surprised by a bill.

Anthropic has made new analytics and cost controls available for Claude Enterprise, intended to give admins more visibility and control over Claude spend. There are four:

- Usage and cost broken down by group and by user in the analytics dashboard.
- New Claude Code value and usage tabs.
- Questions asked in plain language, answered with charts that can be exported.
- Spend alerts for admins and for users.

For the question of who is spending, Marisela opens the analytics dashboard. For the worry about surprises, she relies on spend alerts, which notify admins at 75% and 90% of an organization spend limit.